**Q: New to this. If I give Claude raw text through the Claude API with citations on, do I have to split it up myself? And can it cite just a phrase, like a single date?**

You don't need to split anything. With plain text document citations, you supply one document or several as raw text, and that text is automatically chunked into sentences. Claude then cites those sentences where appropriate.

The sentence is the smallest unit, so a lone phrase or date can't be cited by itself: Claude will not cite text smaller than a sentence. Going larger is possible, since Claude can cite multiple sentences together in a single citation. These behaviors describe the plain text document type, whose citations come back in the char location format.